Claude already runs in Excel and Word at a property management company through Amazon Bedrock. Lettings agents now ask for it in their mailboxes, and Graham, the Microsoft 365 administrator, assumes that installing one more add-in is the whole job.

Claude for Outlook has two extra requirements on any third-party connection path (LLM gateway, Bedrock direct, Vertex AI direct or Foundry direct). It needs admin consent for these permissions in Microsoft Graph, Microsoft's mailbox and calendar API:

```
Mail.ReadWrite
Calendars.Read
User.Read
offline_access
```

Graham can grant the consent via Anthropic's app or via his organization's own Entra app registration. The second requirement is the model: Claude Opus 4.7 or later, or Claude Sonnet 5 or later, must be available on the connection path, which for him means on Bedrock.